**Which conversation rows does sec-default protect at `session.append`?**

Claude Code's sec-default mod continues four kinds of row past the user tier, where a person's plugins sit, so each is kept as made:

- rows the engine injects for the model (the `attachment` and `hook-context` doors);
- a compaction's rows (the `compaction` door: its summary, its boundary and what `/compact` printed);
- a skill's body as the Skill tool hands it over (the `tool-message` door, that tool's rows alone);
- notes that an organization's plugin appends.

Every other row passes as the chain leaves it. That includes prompts, responses, tool results, a person's plugin's notes, and notes the engine itself makes, such as a Stop hook's feedback.